The `/one-pager` command, from the Investment Banking plugin in Anthropic's anthropics/financial-services repository, has a fallback for the case where no PowerPoint template skills exist. Claude is told to ask: "Do you have a branded PowerPoint template file to use? If so, provide the path. Otherwise I'll use a clean professional format." If the user provides a file, Claude analyzes the template's structure to understand its layouts and uses an appropriate layout for the one-pager content.